Two skills and a single command make up what is included in one of the plugins of Anthropic's anthropics/claude-tag-plugins repository. One skill, `config-guide`, serves as reference material on configuring the @Claude agent. The other, `debug-plugins`, works out which configured plugins and skills loaded. The lone command, `/claude-tag-troubleshoot:debug-plugins`, carries the plugin's name as its prefix: claude-tag-troubleshoot.